Failed jobs in a patent-abstract pipeline are supposed to land in a review queue. The worker moves a job there when its Claude API call throws an error. The queue has been empty for a month, yet editors keep finding blank and truncated abstracts for biotech filings.

Those jobs may have been refusals, responses in which a safety classifier (a check on requests and responses) declined the request. A refusal is not an HTTP error. The status is 200 when the response ends before any output, and also 200 when it ends partway through. Error handlers have nothing to catch, and automatic retries never start.

Detection belongs in the app's own code, on the success path. After each call returns, the worker compares `stop_reason` with `refusal`. On a match it drops any partial text and routes the job to review or retries it on another model.